A fitness-class planner on Amazon Bedrock puts each member's typed request inside the system prompt, next to its own instructions. A gym chain now wants to hold the stored conversations in its own bucket, and the developer asks what the chain's reviewers will see.

With Enterprise Frontier Safeguards (EFS), the bucket's location shapes the transcripts. Those delivered to an end customer who holds the bucket and key leave out the platform's system prompt and tool definitions. The members' requests would be invisible to the chain's reviewers, so that content has to move out of the system prompt.

Holding the bucket herself carries a condition too. A platform-held bucket belongs in the AWS account that makes the requests. In any other account, the platform's own transcripts can leave out its system prompt and tool definitions.